Tool use is the Claude capability that gives the model access to information from the outside world. Claude's knowledge otherwise comes from what it learned during training, and tool use extends its capabilities past that boundary. A developer building an application on Claude, for example through Google Cloud's Vertex AI, can use it so that Claude works with fetched information in addition to its training data.